**Q: We finally have one cluster's stack working exactly the way we want. Is there a way, with the Ankra plugin for Claude, to turn it into something like a template for the rest of our clusters?**

A: Ankra calls that a stack profile, and the Ankra plugin has a slash command for creating one:

```
/ankra-profile
```

The command captures a working cluster stack as a reusable, parameterised stack profile for the fleet. The starting point is a stack that already works on a cluster, which is your situation, and the result is a profile with parameters that can be reused across your fleet.